**Collection paths for vaults and credentials: `POST` creates, `GET` lists**

`/v1/vaults` and `/v1/vaults/{vault_id}/credentials` are the two collection paths for secrets in the Claude Managed Agents API (beta). The first covers vaults, which are containers of credentials, and the second covers the credentials in one vault. On either path, the HTTP method picks the action: `POST` creates a new item and `GET` lists the existing ones.

```
POST /v1/vaults                          CreateVault
GET  /v1/vaults                          ListVaults
POST /v1/vaults/{vault_id}/credentials   CreateCredential
GET  /v1/vaults/{vault_id}/credentials   ListCredentials
```